`onSessionJoin()`, a callback of `IZoomVideoSDKDelegate` in the Zoom Video SDK for Linux, is where the Zoom plugin's video-sdk/linux skill begins audio subscription. The override fetches an `IZoomVideoSDKAudioHelper*` through `video_sdk_obj->getAudioHelper()` and proceeds only if the pointer is non-null. It then calls `startAudio()` and, after that, `subscribe()`.

```cpp
virtual void onSessionJoin() override {
    printf("Joined session!\n");
    // Start audio subscription
    IZoomVideoSDKAudioHelper* audioHelper = video_sdk_obj->getAudioHelper();
    if (audioHelper) {
        audioHelper->startAudio();
        audioHelper->subscribe();
    }
}
```